Working over SSH on a remote server, Fatima wants to save a snippet from a Claude Code response, but her clipboard doesn't reach across the connection. She also finds it slow to enter planning first and only then describe the task.

Claude Code 2.1.72 added a shortcut for each. Inside `/copy`, pressing the `w` key writes the focused selection directly to a file. This bypasses the clipboard, which is why it is useful over SSH. Fatima opens `/copy`, focuses the snippet, and presses `w`.

For planning, the `/plan` command gained an optional description argument. Supplying one enters plan mode and starts immediately:

```
/plan fix the auth bug
```

The argument is optional, so she adds the description only when she already knows what she wants planned.